**SPIFFE and OIDC are different standards, so I'd expect Anthropic to need custom logic for SPIRE tokens. How do the two meet?**

A standalone helper, the SPIRE OIDC Discovery Provider, links a SPIRE trust domain to standard OIDC. It publishes `/.well-known/openid-configuration` along with a JWKS (JSON Web Key Set) endpoint for the trust domain's JWT signing keys.

SPIRE's JWT-SVID is an ordinary signed JSON Web Token carrying a workload's SPIFFE identity. Once the provider is running, that token validates like any other OIDC token. For Workload Identity Federation with the Claude API, you register the provider's discovery URL as an Anthropic federation issuer, and Anthropic fetches the JWKS through that issuer's discovery document to check the JWT-SVIDs your workloads present.